**Transcripts remain after a session is over**

A session's transcript in Claude Managed Agents (beta) is kept until you delete it, since sessions are stateful resources. This holds for sessions that use memory stores in self-hosted sandboxes as well. The data-handling status reads accordingly: apart from self-hosted Managed Agents under Legacy ZDR, the feature is not eligible for zero data retention (ZDR).